**Q: If someone joins our Claude org through the invite link, which seat do they get? I'm worried they'll grab our top-tier ones first.**

Assignment starts from the bottom. On Claude Team and Enterprise plans, a person who joins through the shareable invite link is placed in the lowest seat tier that is available. When none are available, the assignment defaults to a standard seat.

Note the word "available": the rule picks the lowest tier among those with an open seat when the person joins. This applies wherever invite links can be used, which covers Team plans and Enterprise plans without single sign-on (SSO). SSO organizations don't have invite links.